**Q: Okay, so `ant beta:sessions create` handed me back a session with status "running", but I haven't told the agent what to do yet. Where does my prompt go?**

Your prompt travels as an event. In Claude Managed Agents, you talk to a session by sending it a `user.message` event, and the `ant` CLI does that with `ant beta:sessions:events send`. Put the `id` from the create output into `--session-id`, and describe the message in `--event`:

```bash
ant beta:sessions:events send \
  --session-id session_01JZCh78XvmxJjiXVy3oSi7K \
  --event '{type: user.message, content: [{type: text, text: "Summarize the benefits of type safety in one sentence."}]}'
```

The event's `type` is `user.message`, and `content` is a list of blocks. Here it holds one block of type `text` whose `text` field carries the prompt. After the agent replies, `ant beta:sessions:events list` shows the conversation.